An operating partner at a mid-sized buyout fund covers nine companies and has perhaps two days a month for each. Every management team says it wants help with AI, and she needs to know where her hours will matter most.

The `ai-readiness` skill, titled "Portfolio AI Readiness", is built for that decision. It belongs to the private-equity vertical plugin in Anthropic's GitHub repository anthropics/financial-services. The skill scans a portfolio for the highest-leverage AI opportunities and ranks where to deploy operating-partner time. It takes in quarterly updates and financials from multiple portfolio companies, identifies the quick wins at each one, and stacks them into a single ranked action list. She ends up with one ordered list for the whole portfolio rather than nine separate wish lists.